# Design Note: Why MCP Needed a Deprecation Policy

Before SEP-2596 (created 2026-04-17), the Model Context Protocol (MCP) retired features case by case, and the cases did not match.

JSON-RPC batching had the shortest life. Revision `2025-03-26` added it, and the very next release, `2025-06-18`, removed it with no deprecation period in between.

The HTTP+SSE transport had no stated end. At the time the SEP was written, the Streamable HTTP backwards-compatibility guidance called it "deprecated" without giving a removal date.

A third case used another word altogether. The values `"thisServer"` and `"allServers"` of `includeContext` in `sampling/createMessage` were labeled "soft-deprecated", with a note that they "may be removed in future spec releases."

Implementers could not tell whether "deprecated" and "soft-deprecated" meant different things, or how long a feature stayed in either condition before it was removed. More retirements were also under discussion. Issue #1540 proposed consolidating `Resource` and `ResourceTemplate`, and SEP-2577 proposed deprecating roots, sampling, and logging. Both were open then, and neither had a process to follow.

At their meeting on April 1, 2026, the MCP Core Maintainers agreed that the protocol needed "a formal versioning status and a defined deprecation cycle", recording "direction agreed, mechanics TBD." SEP-2596 proposed those mechanics.

One of its decisions settled the vocabulary. The term "soft-deprecated" is retired, and its existing uses in the specification are reclassified as Deprecated. That state has a defined meaning: the feature remains in the specification, is scheduled for removal, and has a documented migration path. SEP-2596 is kept as a historical record, and the current MCP specification and changelog give the authoritative requirements.